**`ANTHROPIC_MODEL` together with `ANTHROPIC_DEFAULT_HAIKU_MODEL`**

`ANTHROPIC_MODEL` and `ANTHROPIC_DEFAULT_HAIKU_MODEL` can be set as a pair to customize Claude Code's models further on Google Cloud's Agent Platform, formerly Vertex AI. The first variable names the primary model, and the second names the Haiku model. This Bash or Zsh example uses `claude-opus-4-8` as the primary model and `claude-haiku-4-5@20251001` for Haiku:

```bash
export ANTHROPIC_MODEL='claude-opus-4-8'
export ANTHROPIC_DEFAULT_HAIKU_MODEL='claude-haiku-4-5@20251001'
```